**Why a runner image build stops at the Agent Proxy CA step**

When a Claude Code self-hosted runner image fails while adding the CAs of the self-hosted Agent Proxy (public beta), a `.crt` file may contain a private key or more than one certificate. These checks in the `RUN` step reject both:

```dockerfile
 && ! grep -q 'PRIVATE KEY' ./*.crt \
 && (for f in ./*.crt; do [ "$(grep -o -- '---BEGIN' "$f" | wc -l)" = 1 ] || exit 1; done) \
```

For a chain, save every certificate separately. To trust an old and a new CA together, give the new file a different name like `serving-ca-new.crt`, and replace runners that are already running afterward. Each extra file is added to the Dockerfile's `COPY` line.